To record who created an object, the Claude API's organization API key reference uses two pieces of information: what kind of actor it was, and that actor's ID. The kind goes in a `type` field that allows only `"service_account"` or `"user"`. The ID goes in a string field named `id`. Together these two fields make up the `APIKeyCreatedBy` object.